**Q: AthenaHQ plugin for Claude: which numbers can it report?**

The analytics in the AthenaHQ plugin for Claude cover nine areas: share of voice, mention rate, citation rate, average position, trends, prompts, sources, attributes and competitor benchmarks. AthenaHQ is a platform for measuring and improving how brands appear across AI answer engines, and these analytics describe that visibility. One condition affects what comes back. In Claude-authenticated sessions, Claude-sourced answer text is excluded from returned results, along with the prompt, source and finding records derived from those answers. The other supported engines remain available.